Step 6 of the Claude Code Migration Kit declares a migration done by running the judge, a harness that tests original and ported code on equal terms. For that reason the harness stays in version control and keeps running throughout. The user must also agree it is real before Step 1 begins, after seeing four things: the harness itself, the portable versus internal-bound test counts, the reviewer findings, and the two validation runs (clean pass and caught mutations). This stop for sign-off closes `prompts/00b-judge-setup.md`.